A publishing group runs several imprints, each with its own Claude organization linked under a parent organization. A developer's nightly report reads security control results for one imprint, and he now wants it to cover them all.

The report calls the Compliance API's Security posture results endpoint, `GET /v1/compliance/organizations/{organization_id}/security_posture`. Two properties of the credential decide what it can read. First, it must be a Compliance Access Key with either the `read:compliance_org_data` scope or the `read:org_audit` scope. Second, the key must cover the organization named in the path.

His current key was made for a single organization, and such a key can name only that organization. A key for the parent organization can name any linked organization, which suits a group-wide report. With the parent key he sends one request per imprint, changing `organization_id` each time.